**`JoinParam` (Zoom Meeting SDK for Linux)**

`JoinParam` carries the details a bot needs to enter a meeting in the Zoom plugin's Meeting SDK Linux pattern. Its `userType` is set to `SDK_UT_WITHOUT_LOGIN`, and the meeting number, display name and password go into `meetingNumber`, `userName` and `psw` under `join_param.param.withoutloginuserJoin`. The structure is then passed to `meeting_service->Join`. The plugin's guide warns developers to check their SDK version for the exact field names.

```cpp
JoinParam join_param;
join_param.userType = SDK_UT_WITHOUT_LOGIN;
auto& params = join_param.param.withoutloginuserJoin;
params.meetingNumber = meeting_number;
params.userName = "Transcription Bot";
params.psw = meeting_password;

meeting_service->Join(join_param);
```